**Troubleshooting: earlier reasoning disappeared after a model switch, but `"error"` mode raised nothing**

*Symptom.* Your Claude API client replays `thinking` blocks and sets `prefix_mismatch_behavior` to `"error"`. Partway through a conversation, the client moves from `claude-fable-5-1` to `claude-opus-5`. The call comes back with a 200, yet the earlier reasoning was not used.

*Cause.* Two separate checks apply to every replayed block. The API starts with the model check, which decides whether the current model reads blocks from the model that wrote them. The prefix check, which verifies that the conversation before the block has not been altered, runs afterwards. The `"error"` value makes conversation edits loud, and it does nothing comparable for a change of model. No error setting exists for the model check at all. A block that the current model cannot read gets dropped from the call instead of being rejected. Claude Opus 5 cannot read Claude Fable 5.1's blocks, so they were left out.

*Is the 200 a bug?* No. As of 2026-09-03, switching models does not fail a request. Upgrades, downgrades, round trips and even a downgrade paired with an edit all succeed with status 200, whether the mode is `"error"` or `"drop_block"`. This was observed on the Claude API with `claude-opus-5`, `claude-opus-5-5`, `claude-fable-5` and `claude-fable-5-1`.

*What to do.* Stop treating the HTTP status or `"error"` mode as a detector for this loss. With the beta header on, the API reports each dropped block with the type `thinking_dropped` and the reason `model_binding_mismatch`. Before routing, look up which models read which blocks on the Preserved thinking page, which also carries the current rule.